Which sales territory earned the most? A coffee wholesaler's assistant answers by having Claude fetch each territory's orders one at a time and add them up by reading.

Programmatic tool calling on the Claude API lets Claude write a loop instead. Include the code execution tool (version `code_execution_20260120` or later) and give your `query_database` tool `"allowed_callers": ["code_execution_20260120"]`. Claude can then write Python like this, which runs in the code execution container:

```python
regions = ["West", "East", "Central", "North", "South"]
results = {}
for region in regions:
    rows = json.loads(await query_database({"sql": f"<sql for {region}>"}))
    results[region] = sum(row["revenue"] for row in rows)

top_region = max(results.items(), key=lambda item: item[1])
print(f"Top region: {top_region[0]} with ${top_region[1]:,} in revenue")
```

Each call is awaited with a dict of arguments, and `json.loads` parses the JSON that your tool returns. The sums stay in code, and only the winning region is printed.